**Which call gives me proof that a specific Access Transparency event is in my organization's log on the Claude Compliance API?**

Request an inclusion proof from the transparency log (beta) with `GET /v1/compliance/transparency_log/inclusion?leaf_index={index}`. The `leaf_index` parameter is the event's position in the log. It is a required integer of zero or greater. You can also pass `organization_id`, an optional string. This curl example asks for position 41:

```bash
curl --fail-with-body -sS -G \
  "https://api.anthropic.com/v1/compliance/transparency_log/inclusion" \
  --data-urlencode "leaf_index=41" \
  -H "x-api-key: $ANTHROPIC_COMPLIANCE_ACCESS_KEY" \
  -H "anthropic-version: 2026-10-21"
```

Use the same key and scope as for the Activity Feed.